**Enterprise applications and App registrations in Entra ID**

Enterprise applications is Microsoft's term for integrated apps in Entra ID, and the name has nothing to do with the Claude Enterprise plan. The Claude SCIM provisioning app lives there. App registrations is a separate admin area, and it holds the SSO/OIDC app. IT admins frequently open the wrong one. The distinction matters when diagnosing an SSO/SCIM email mismatch for a Claude Enterprise plan or a Console organization that uses SCIM provisioning.